A legal-tech startup feeds long contracts to Claude, and its backend engineer, Tobias, estimates prompt size by dividing the character count by a number he guessed. He doesn't trust the estimate and wants a figure from the API itself.

In the Anthropic TypeScript SDK, the method for counting tokens is `client.messages.countTokens`. It sits on the `messages` resource of the SDK's `client` object, next to `create` and `stream`, but it has an endpoint of its own: POST /v1/messages/count_tokens. It accepts one object of parameters and returns a `MessageTokensCount`, not a `Message`.

```ts
client.messages.countTokens({ ...params })
// POST /v1/messages/count_tokens -> MessageTokensCount
```

When Tobias searches his request logs, he should note the spelling difference: the TypeScript method is camel-case `countTokens`, and the URL segment is `count_tokens` with an underscore.